**If I set a default repository spend limit for Claude Code Review, does that amount get divided among all our repos? And what if one repo already has its own limit?**

It isn't divided. The **Monthly spend limit per repository** row, found under the **Repositories** table in **Organization settings > Claude Ship**, sets one default for all repositories, and every repository receives the full amount.

A limit set on a specific repository takes priority over the default. To drop such a limit, open that repository's **Edit** dialog, clear the field, and click **Save**. The repository then falls back to the default, provided you've set one. Repository limits are in US dollars at list price, and the organization's other limits stay in effect.